Manual-flow certificate renewal for MCP tunnels on Claude Platform (research preview, Docker Compose) leaves the Console-registered CA unchanged. Two `openssl` commands do the work, with `TUNNEL_DOMAIN` set to your tunnel's domain. The first builds a signing request from the current key:

```bash
openssl req -new -key data/tls.key -out /tmp/server.csr \
  -subj "/CN=${TUNNEL_DOMAIN}"
```

The second has the existing CA sign a 90-day certificate and writes it over `data/tls.crt`:

```bash
openssl x509 -req -in /tmp/server.csr \
  -CA data/ca.crt -CAkey data/ca.key -CAcreateserial \
  -out data/tls.crt -days 90 \
  -extfile data/tls.ext
```